`gen_ai.request.reasoning.level`, `anthropic.thinking.type`, and `anthropic.thinking.budget_tokens` are attributes of the `anthropic.messages.create` OpenTelemetry span that the Claude API and the Anthropic SDK emit for a Messages API request. The first, a string, is the `effort` in the request's `output_config`. The second, also a string, is the request's `thinking.type`. The third, an `int`, is the `budget_tokens` in the request's `thinking` object. Each one is absent when the request doesn't set the matching value.